A report or audit on paid advertising can involve just one platform, say LinkedIn Ads, or span several, such as Google Ads, Meta Ads, TikTok Ads and Microsoft Ads. Both cases are among the stated uses of a component that runs paid ads across platforms through Markifact. In the Ads by Markifact plugin for Claude, this component is named `ads`.